**What does "Yes (qualified)" mean for cache diagnostics?**

*Cache diagnostics gets "Yes (qualified)" for ZDR. Qualified how?*

For zero data retention (Legacy ZDR and the beta Enterprise Frontier Safeguards ZDR), "Yes (qualified)" means that your prompts and Claude's outputs are not stored, but one bounded technical artifact is kept briefly so the feature can function.

With cache diagnostics (`/v1/messages` with `diagnostics` on the Claude API), that artifact is a fingerprint made of cryptographic hashes and token-count estimates. It is retained briefly so it can be compared against your next request.

HIPAA readiness is a plain no, although prompt caching itself is HIPAA eligible. If your organization has HIPAA readiness enabled, don't send protected health information (PHI) through cache diagnostics, and don't depend on the API to block it.